A recruiting coordinator at a mid-sized logistics firm spends her Monday mornings opening one hiring record after another to piece together where each open role stands. She already works in Claude and wonders whether it can reach that hiring information directly.

BrightHire is a listing in the Claude marketplace meant for this kind of work. Its stated purpose is to "Search, summarize and analyze hiring data," three verbs that match her Monday routine of finding records, condensing them and drawing conclusions from them. The listing is at claude.com/marketplace/plugins/brighthire, and it carries an "Add to Claude" link, which opens in a new tab. She would go to that address and follow the link to add BrightHire to Claude.